Twenty-eight display columns is the most text a footer badge in Claude Code shows, and anything wider is cut off. These badges are the clickable links that appear below the input box after a regex matches a tool result or one of Claude's responses. By default, the text on a badge is whatever the regex matched, such as `PROJ-1234`. To show something else, add the optional `label` field to the entry in `footerLinksRegexes`, which goes in user or managed settings. The 28-column truncation still applies to it.